**I assumed zero data retention covers everything on Claude Platform, so a Managed Agents session that works on a GitHub repo leaves nothing behind once it ends. Is that right?**

No. Claude Managed Agents (beta) is not eligible for zero data retention (ZDR), and sessions that access GitHub fall under that rule. A session is a stateful resource, and its transcript stays stored until you delete it yourself. Finishing the work on the repository doesn't remove the transcript.

One exception exists: self-hosted Managed Agents under Legacy ZDR is eligible. Outside that combination, expect session transcripts to persist, and delete them when you no longer want them kept.